The `Advice` block in `claude plugin validate` output, available in Claude Code v2.1.295 or later, reports that a plugin's README lacks a line installing the plugin from a marketplace, and it supplies one to add. For a `deploy-helper` plugin the suggestion looks like this, a form that works in one step on Claude Code 2.1.275 or later:

```text
/plugin install deploy-helper --marketplace acme/tools
```

Advice counts as neither an error nor a warning, and the verdict stays the same.